# Questions and Answers on Reviewing Layered AI Vendors

These answers describe the `vendor-ai-review` skill in the `ai-governance-legal` plugin of Anthropic's claude-for-legal GitHub repository.

**Can the review rely on what a vendor is known to do with API inputs?**
No. The skill says that terms on using API inputs to train or improve models have historically differed widely: permitted by default at some vendors, prohibited at others, and changed over time at many. Claude is told to read the specific agreement before taking any view of a vendor's current stance.

**Whose terms need attention?**
The skill lists five layers to map before the review starts. At the top is the end-user SaaS application that the organization signs up for. Next is an API gateway or orchestration layer (examples given are Azure OpenAI Service, AWS Bedrock, Google Vertex and LangChain-hosted), often unseen yet always carrying its own terms. Third is the model provider, for example Anthropic, OpenAI, Google or Meta. Fourth is the hosted knowledge base or RAG source, which might be a vector database, a third-party data corpus or a retrieval service. Fifth are additional subprocessors: analytics, logging and fine-tuning partners.

**Which wording does Claude search for to see whether commitments pass between layers?**
Such wording is called flow-down language. The skill lists five phrases:

- "subprocessor obligations no less protective than"
- "flow-down of data commitments"
- "back-to-back terms"
- "Provider shall ensure that its subprocessors are bound by"
- "equivalent obligations"

**How does the review finish?**
It ends with a next-steps decision tree tailored to the findings. The defaults are draft the X, escalate, get more facts, watch and wait, and something else, and the lawyer chooses among the branches.